Which algorithm does the Claude API apply when it limits how fast an organization sends requests and tokens? Each usage tier has a maximum number of requests per minute and tokens per minute, enforced to prevent misuse and manage capacity. The approach that the Claude API uses for this rate limiting is the token bucket algorithm.